**Q: We pinned our self-hosted runner image to Claude Code v2.1.224, which I remember as the minimum. That covers Claude Tag and a self-hosted Agent Proxy too, doesn't it?**

It only covers the runner's baseline. The minimum depends on what the runner does:

- The runner itself requires Claude Code v2.1.224 or later.
- Serving Claude Tag sessions requires v2.1.229 or later.
- With a self-hosted Agent Proxy, build the image with v2.1.352 or later.

If you plan to use both Claude Tag and a self-hosted Agent Proxy, build with at least v2.1.352. For the egress check script, also add the `iputils-ping` package to the image. Claude Code self-hosted environments are in public beta on Team and Enterprise plans.